`joinMeeting` and `startMeeting` are the two calls in the `@zoom/meetingsdk-react-native` wrapper that put a React Native app into a Zoom meeting, with the signatures `joinMeeting(config)` and `startMeeting(config)`. What they return is a numeric status/error code, and that code comes from the native layer. The `zoom-meeting-sdk-react-native` skill, part of the partner-built Zoom plugin in anthropics/knowledge-work-plugins, lists this behavior among its critical notes.